**Why Claude refuses an installer or shortcut exported from an MCP App**

Programs, installers, shortcuts, and certain kinds of scripts can't be saved to a user's device from an MCP App, the interactive UI that an MCP server displays in Claude. A developer who passes such a file to `app.downloadFile` (available in `@modelcontextprotocol/ext-apps` 1.1.2 or later) gets a refusal from Claude. What decides the outcome is the extension at the end of the file name: Claude turns the file away if that extension appears on its blocked list. Scripts are only partly covered, so some script types can still be downloaded.